**Q: My understanding is that once I list a folder in the config, Claude Desktop can move or overwrite files there without asking. Is that right?**

That's mistaken. Listing a directory for the Filesystem Server, a local Model Context Protocol (MCP) server, makes the directory accessible, but Claude still requests your approval in Claude Desktop before it executes any file system operation. The approval step is what keeps you in control of each action.

Read every request carefully before you approve it. If the proposed action isn't one you're comfortable with, deny it; that option is always available. The review matters because the server runs with your user account's permissions, so it can perform any file operation you could perform by hand.